**`sandbox_egress_restricted` on Delete Spend Limit**

`sandbox_egress_restricted` is one of the error codes listed for the Claude API's Delete Spend Limit endpoint, the beta organization endpoint `DELETE /v1/organizations/spend_limits/{spend_limit_id}` that deletes a spend limit. The code is returned with HTTP status 403. As with the endpoint's other specific code, it appears in the response body as the value of `error.details.error_code`.